A QA tool has Claude operate a desktop application to test its forms. It worked with Claude Fable 5 on the Claude API, but after the model name changed to `claude-fable-5-2`, each request returns a 400 error.

The culprit is the computer use tool version. Claude Fable 5 accepts a `tools` entry of type `computer_20251124` with its beta header. Claude Fable 5.2 returns a 400 error for that tool on every platform except Amazon Bedrock.

The replacement is the computer use toolset. The developer should remove the `computer_20251124` entry and declare `computer_toolset_20260801` in its place. The agent loop, which is the application code that handles the model's tool calls, must also be updated for the toolset. Claude Mythos 5.2 behaves the same way, returning a 400 error for `computer_20251124` anywhere except Amazon Bedrock.